**Poll for Work, Acknowledge Work and Record Heartbeat**

Poll for Work, Acknowledge Work and Record Heartbeat are three environment endpoints in the Claude API beta reference:

```
GET  /v1/environments/{environment_id}/work/poll
POST /v1/environments/{environment_id}/work/{work_id}/ack
POST /v1/environments/{environment_id}/work/{work_id}/heartbeat
```

The pre-built environment worker provided in the SDKs and CLI calls them automatically, for orchestrating sessions with self-hosted sandbox environments. They are documented for reference only; developers do not need to invoke them directly.